The head of IT security at a logistics company has a board question to answer: are large firms using AI only to find weaknesses in their systems, or also to fix them? KPMG's account covers both steps. Todd Lohr, KPMG US Vice Chair and Head of Client Technology & Innovation, said in an interview published by Anthropic on November 23, 2026 that KPMG had built frontier AI cybersecurity services.

He described a two-part process. First, KPMG was using Claude Mythos to look at vulnerabilities across the enterprise. Second, it was "using AI to quickly patch and secure the enterprise against them." Lohr named Claude Mythos for the search, and said only "AI" for the patching. Elsewhere in the interview he called this an area where KPMG was investing heavily alongside partners like Anthropic.